The Ensemble View is Phase 3 of the Adversity Response Planning skill in Anthropic's Bio-Research plugin. It holds that a researcher picks not one project path but an ensemble of possible projects that share a constant core theme. The ensemble contains the original plan and paths for a failed assumption, a technical barrier, or being scooped, all leading to impactful results of different kinds. With this reframing, the skill says, adversity is not failure but the discovery of which path one is actually on.